`type`, `content` and `signature` make up an on-demand `compaction` block, the summary Claude returns when an application sends the `compaction` parameter (Claude API beta). `content` is readable summary text, yet the block has to go back exactly as the API returned it, signature included. After the block replaces the summarized messages, every request carries exactly one such block and the `compact-2026-09-04` beta header.

```json
{
  "type": "compaction",
  "content": "Summary of the conversation: the user is planning a trip itinerary.",
  "signature": "EuYBCkQY..."
}
```